**Rewriting history in a data-pipeline agent**

A developer's ETL assistant on the Claude Messages API runs long imports as async tools. A cleanup step overwrites old "still importing" results with newer text and prunes calls after summarization. Since adding it, requests have started failing the prefix check of preserved thinking, which examines the earlier part of the conversation.

With async tools, edits that can fail this check include:

* Adding the wait tool entry, or changing it.
* Editing a result that precedes a response containing a thinking block.
* After a compaction summary, dropping or editing a call that was still running at that point, or that call's latest result before it.

The cleanup step does the second and third. The developer should leave those items as sent and append updates instead, because running results and late results added at the end pass the check. A failure's outcome depends on the model.